When the API stops accepting a value that an environment sends in the `anthropic-beta` header, users of the Anthropic Terraform provider fix it by correcting the `betas` list on `anthropic_beta_environment` and applying with the refresh turned off:

```shell
terraform apply -refresh=false
```

Values in that header come from three places: `managed-agents-2026-04-01`, which is always included, the `betas` set on the provider, and the resource's `betas`. An edit confined to the resource's list is an in-place update.